**Claude on Google Cloud: whose retirement date counts?**

*We reach Claude through Google Cloud. I figured "Google Cloud" had a single schedule. Does it?*

It has two offerings, and the operator decides the schedule. Claude Models on Google Cloud (Anthropic managed) is operated by Anthropic, so Anthropic's published dates apply there, just as they do for the Claude API, Claude Platform on AWS and Microsoft Foundry. When one of those platforms has a different date for a model, Anthropic publishes that date under the platform's name. Claude Models on Google Cloud (Google managed) is partner-operated, like Amazon Bedrock. Partner-operated platforms set their own retirement schedules, so both the lifecycle status and the dates of a model can differ. Find out which offering you use, then read the matching model table.